**"Development standards" in Tseha: what's included?**

Three things are included: the organization's coding conventions, its project structure and its framework-specific rules. Tseha is listed in the Claude marketplace with the tagline "Your coding standards, live in Claude," and development standards are one of the five kinds of information it provides to Claude. The other four are components, design tokens, package definitions and component updates. The standards are the organization's own, which fits the purpose stated in Tseha's listing: generated code should match how the team actually builds.